# Questions about the Default cloud environment in Claude Code

**Where does Default come from?**
Every Claude Code cloud session runs in a cloud environment, so onboarding sets one up, named Default, for a user who has none yet. The exception is an organization that has turned off personal environments, where onboarding does not create it.

**Does the terminal create it too?**
In CLI flows Claude Code tries to create Default on the user's behalf. One such moment comes after `/web-setup` sends the user's token.

**What happens in web onboarding?**
The plan decides. On Pro, Max, and Ultra, Default arrives automatically. On Team and Enterprise, claude.ai/code creates it in some organizations, while in others the user meets a form titled **Create your first cloud environment**.

**How should that form be filled in?**
Leaving its defaults as they are and clicking **Create & finish** produces the same Default environment.

**What is configured in Default?**
Nothing of its own. Network access is at the **Limited** level, which lets sessions reach package registries and other allowlisted domains. No environment variables and no setup script are defined, so a session begins with only the pre-installed tools.

**Does a user have to select Default?**
Not while it is the only environment available. In that case all cloud sessions run in it. Choosing becomes relevant once a second environment exists.